Anonymization of an organization's data is something Anthropic may do for research or statistical purposes, but only if the organization's contract with Anthropic permits it. Where Anthropic anonymizes data on that basis, it may retain the anonymized information for longer. This provision belongs to Anthropic's data retention policy for commercial products such as Claude for Work and the Anthropic API.